**Q: I'm about to read through the Claude for Manufacturing plugin's files. How is it laid out?**

The Claude for Manufacturing plugin has three main areas.

- `skills/` holds the seventeen skills, twelve atomic and five chains. Each skill's `SKILL.md` is its entry point, and the detail is in that skill's `reference/` folder.
- `shared/` holds the rules that every skill links: approval gates, computed figures, replies and saved pages, and live dashboards. It also contains the contracts in `shared/contracts/` and the plant setup script in `shared/scripts/`.
- `.claude-plugin/` and `.mcp.json` hold the plugin manifest and the one declared connector, which is Autodesk Fusion.